A workspace admin at a nonprofit that builds mapping tools has been told to switch on reporting that shows how much of the team's GitHub work involves its AI coding assistant. He wants the steps in order.

The reporting is Claude Code contribution metrics, which Anthropic made available in beta for Claude Team and Enterprise customers on January 29, 2026. Enabling it takes three steps:

1. Install the Claude GitHub App for the organization.
2. Go to Admin settings > Claude Code and toggle on GitHub Analytics.
3. Authenticate to the GitHub organization.

The GitHub connection matters because contribution data is calculated by matching Claude Code session activity with GitHub commits and pull requests. After setup, metrics begin populating automatically as the team uses Claude Code. Anthropic's documentation has detailed setup instructions and guidance on interpreting the metrics.